**We already run a backend and just want it to make a few calls to Zoom's API. Would the Zoom plugin for Claude steer us to Zoom Rivet anyway?**

Not by its own guidance. The `rivet-sdk` skill in the partner-built Zoom plugin tells Claude to chain with the plugin's `rest-api` skill when a user only needs direct API calls from an existing backend, which describes your case. Zoom Rivet, a Node.js server framework, is the choice the skill gives Claude for a different situation: the user wants a Node.js server that combines Zoom auth, webhooks and API calls with minimal glue code.